The `--profile` flag of the latest Claude Platform `ant` CLI leads to failed API requests in two cases, assuming no key or token is piped to the command. One is a profile that doesn't exist. The other is a profile that is signed out and holds no federation settings. `ANTHROPIC_PROFILE` is more lenient in one respect: a nonexistent profile named there also makes requests fail, except when `ANTHROPIC_API_KEY` or `ANTHROPIC_AUTH_TOKEN` is set.